**Recovering from `The block is bound to a different conversation`**

`The block is bound to a different conversation` appears in a Claude API error on models with preserved thinking. It means that a thinking block was sent back after a change to the system prompt, the tools, or a message that precedes the block. Dropping the invalid thinking blocks lets the conversation continue. For prevention, append updates instead of editing content that was already sent.